**Can I track progress with a single `currentPhaseIndex` that I increment on each phase event?**

That is fragile. In Claude Managed Agents (beta), the phases of a workflow run do run one at a time, in the order of the `phases` list from `workflow_run.created`, each at most once. The API doesn't guarantee that behavior, however, and an incrementing index depends on it.

Your code has to survive three situations: more than one phase open at once, a phase event whose `workflow_run_phase_id` isn't in `phases`, and a listed phase that never starts. The last one can happen even in a run that completes. Keeping state per phase ID, and matching each end to its start by `phase_started_id`, handles all three.